**Q: How does an MCP client know in advance that a tool call will ask questions and then turn into a background task? Do I need to track a mode?**

The client doesn't know in advance, and no state has to carry between the two modes. In SEP-2663 (the MCP Tasks Extension proposal, created 2026-04-27), multi round-trip requests and tasks compose through `resultType`, the discriminator that labels what kind of result a response holds. Each response is typed independently, and your client changes behavior according to the value received: `"input_required"` belongs to the multi round-trip flow, and `"task"` is reserved for the Tasks Extension.

Because the client cannot foresee that the server will create a task, a ban on this combination would have no protocol-level way of being enforced. SEP-2663 is a Final historical record, and the current MCP specification is authoritative.